"Not separately disclosed" is the wording that S&P Global's tear-sheet skill (anthropics/financial-services) tells Claude to put in the R&D row of the Corporate Development tear sheet's Financial Summary when a target does not report R&D expense on its own. It replaces "N/A". The skill's reasoning is that the absence is itself informative, because it suggests R&D may be embedded in cost of goods sold (COGS) or selling, general and administrative expense (SG&A).